Dmitri is writing a small inventory tool that records each bot identity the moment his script makes it. He needs to define the columns of his table before the first call.

The response of Create Service Account in the Claude API (`POST /v1/organizations/service_accounts`) tells him what to store. It returns a `ServiceAccount` object, which describes a named non-human identity in the organization, and it has eleven fields:

- Identity: `type` (the value `"service_account"`), `id`, `name` and `description`.
- Role: `organization_role`, either `"admin"` or `"developer"`.
- Times: `created_at`, `updated_at` and `archived_at`.
- Actors: `created_by_actor_id`, `updated_by_actor_id` and `archived_by_actor_id`.

Dmitri should allow null in five columns, because `description`, `archived_at` and the three actor fields are each a string or null. The three time fields use the date-time format.